**Is the Slack integration out of beta yet?**

Priyanka runs IT for a regional furniture retailer. Months ago she heard that staff could bring Claude into their Slack conversations, but her policy is to hold off on tools that still carry a beta label. Her company has a Team plan, and she wants to know whether she can now put the feature on her rollout list.

She can. The feature is called Claude Tag in Slack, and it became generally available after its public beta. General availability covers two account types: Team plans and Enterprise plans. Since the retailer is on Team, its plan is one of the two that qualify, and the beta condition that kept Priyanka waiting no longer applies. Her next step is to ask a Claude organization Owner to set up Claude Tag in Slack.